**Orchestrator strategy on the full BrowseComp set**

On harder browsing work, an orchestrator (one model delegating to a worker model on the Claude Platform) did not pay in Anthropic's measurements. Across the full BrowseComp benchmark for browsing agents, Claude Fable 5 working alone reached the accuracy of the orchestrator configuration measured on that set at 22% to 30% lower cost. The saving from delegation appeared on a different sample: 10 routine problems that both a delegated setup and Claude Fable 5 alone had already solved.